# Troubleshooting: the human override count in the MongoDB Atlas fraud-review agent

**Applies to:** the Claude Cookbook example that runs a fraud-review agent on Claude Managed Agents, in Python with `pymongo`, and reads its audit trail back from MongoDB Atlas.

**What is counted.** An override is an escalated case in which the reviewer's verdict differs from the agent's recommendation. The example derives it from `audit_events`:

```python
audits = list(db["audit_events"].find({"timestamp": {"$gte": run_start}}, {"_id": 0}))
overrides = [
    a
    for a in audits
    if a["event_type"] == "escalated_to_human"
    and a["event_data"].get("human_decision") != a["event_data"].get("recommended_decision")
]
```

**The count is 0.** In an interactive run this is expected if you agreed with the agent at every approve/reject prompt. Escalation events were still recorded, but none has differing values.

**The count is 1, and nobody typed anything.** The `AUTO_APPROVE` flag is set. It replaces the inline prompt with a stand-in reviewer for unattended runs such as CI. The stand-in accepts each recommendation except on the seeded ID `txn-review-struct`, where it reverses the verdict on purpose. One override is the expected result in this mode.

**The results include rows from earlier runs.** Check the query filters. `audit_events` and `transaction_decisions` are append-only, so previous runs' documents remain in them. Set `run_start = datetime.now(UTC)` before the run starts and scope both reads to it. The two collections use different field names: audit events are filtered on `timestamp`, as above, and decisions on `created_at`:

```python
decisions = list(db["transaction_decisions"].find({"created_at": {"$gte": run_start}}, {"_id": 0}))
```